**`client.files` namespace**

`client.files` is where Files API calls live in the Anthropic SDK 2.x, according to the Claude Skills Cookbook (skills/README.md in anthropics/claude-cookbooks). The cookbook states that the Files API is GA (generally available) in that SDK version, which is why its examples use this namespace. It adds that the older `client.beta.files` namespace still works. The Files API is the interface used to download documents that Skills generate.

```python
content = client.files.download(file_id="file_abc123...")
```